**Q: I grouped my Claude usage report by user profile and one row has no profile ID at all. Is that a bug, or a deleted customer?**

That row is expected. When you group Usage and Cost Analytics API results by `user_profile_id`, the row where that field is null collects two kinds of usage. One is usage that didn't name any user profile. The other is usage that's metered separately from requests, and code execution container time is an example.

If you're building per-customer reports for a Claude Platform OAuth Linked billing (beta) app, where each customer has a user profile, handle the null row as its own bucket. Make sure your code accepts a null ID and doesn't try to look it up as a customer.